Dividends, rights issues and stock splits for Indonesian listed companies appear in a corporate action calendar that Claude can consult through a marketplace connector. The same connector delivers other fundamentals: news, disclosures from the Indonesia Stock Exchange (IDX), company profiles, key statistics and ratios, and financial statements. The connector is Invezgo, which links Claude to Indonesian stock market data.